Pointing cosign or a Docker build at Anthropic's published MCP tunnel release for Claude Enterprise requires a full reference that ends in `@<digest>`. The tunnel client's image uses the path `images/tunnel-client`, the image for setup and `mcp-proxy` uses `images/tunnel-gateway`, and the Helm chart uses `charts/tunnel`. The digests come from the MCP tunnel releases page. In front of every path goes the same registry location, `us-docker.pkg.dev/anthropic-public-registry`.